"Which route name does Anthropic expect?" A developer at a bookstore chain has a web service full of existing routes and worries that the new one for approving staff Claude requests must sit at a prescribed location.

No location is prescribed. In Inference hooks (Claude Enterprise organizations only), Anthropic sends an HTTPS `POST` to the AI security server, the organization's allow-or-deny service, at exactly the URL that the administrator configures. The whole URL is the endpoint, and Anthropic adds no suffix. If the administrator enters `https://example.com/internal/verdicts`, then `/internal/verdicts` is the path his handler serves.

One condition matters for the bookstore, which recently moved to a new domain and forwards traffic from the old one. The configured URL has to be the final destination, since the server must respond without redirects. The administrator should enter the new address directly.